**Our repos live on github.com. Can Anthropic handle the git side for sessions on our Claude Code self-hosted runners?**

Yes, you can request that. Start the runner with `--use-anthropic-git-proxy` to ask Anthropic to serve git for that runner's sessions. If you'd rather configure it through the environment, set this variable:

```
CLAUDE_RUNNER_USE_GIT_PROXY=1
```

The option applies to repositories on github.com, and the runner host needs Git 2.32 or later. The runner's `github.com` git traffic then goes through `api.anthropic.com`, though you still need a network path to `github.com` if you set `--push-outcome-on-release` or push from a `post-session` hook. Self-hosted environments are in public beta on Team and Enterprise plans.